**Same service, different prompts**

Wen, a platform engineer at a game studio, routes Linear through the studio's own gateway for load monitoring. Producers are prompted whenever Claude looks up an issue, while a partner studio says its lookups run straight through.

In Claude Desktop on 3P, version 20.3155.0 or later, read-only tools with no `toolPolicy` entry run without a prompt in the Claude tab only on recognized MCP servers. Claude Desktop recognizes a remote server by the exact `url` in its `managedMcpServers` entry, such as:

```json
"url": "https://mcp.linear.app/mcp"
```

Wen's gateway address doesn't match. On any other server, such as an organization's own gateway in front of the service or another path on the same host, read-only tools follow the same approval rules as the server's other tools. The exception to URL matching is a self-hosted Microsoft 365 server, recognized from version 20.12914.0 by its `name` and `transport`.